**A two-step workflow for support tickets**

A workflow on Claude Platform runs several requests in an order set by code, and one for support tickets could have two steps:

1. A first request to Claude sorts the ticket into one of three kinds: refund, technical question, or general question.
2. The code sends the ticket in a second request, with the prompt and help articles for that kind of ticket.

Each kind has its own prompt, so a change to the refund prompt doesn't touch the technical replies.